**For the GCP side of `anthropic_beta_external_storage`, am I right that it wants the project number and not the project ID?**

Yes. The attribute is `provider_config.gcp.project_number`, and it takes the project number of the Google Cloud project that holds the bucket. The project ID is not what this field expects. Its type is String, so the number goes in quotes:

```terraform
provider_config = {
  gcp = {
    bucket_name    = "acme-safety-retention"
    project_number = "<project_number>"
    region         = "us-east5"
  }
}
```

It pays to get the value right before the first apply with the Anthropic Terraform provider. `provider_config` cannot be updated in place, so correcting `project_number` later replaces the External Storage resource by destroying and re-creating it.